**Deletion confirmation for connected folders in Claude Desktop**

The deletion check in Claude Desktop applies to folders on your computer that you've connected, meaning folders you've given Claude access to. By default, Claude asks you before permanently deleting files in them. The protection has two gaps. It doesn't cover computer use, the feature in which Claude operates apps by clicking, typing, and navigating your screen. It also doesn't cover the files a task keeps for itself, whether those are in the cloud or on your computer.